**Our PHP wrapper forwards every config value into the Claude client. Safe on v1?**

*We have a helper that always hands `apiKey` and `authToken` to the constructor, with blanks as empty strings.*

That helper will break. In v1 of the Anthropic PHP SDK, the release for Claude API version `2026-10-21`, `Anthropic\Client` accepts a single credential from `apiKey`, `authToken`, or `credentials`. Two or more raise `\InvalidArgumentException`:

```php
// Throws "Pass at most one of `apiKey`, `authToken`, or `credentials`. Received `apiKey`, `authToken`."
$client = new Client(apiKey: $key, authToken: $token);
```

Earlier versions accepted that call and sent the key as `X-Api-Key` and the token as `Authorization`.

Your blanks matter too. Only `null` means "not passed". An empty string counts as passed, which is why `new Client(apiKey: '')` sends no credential at all. Convert unused values to `null` before they reach the constructor.